**Sizing a superiority trial measured by a mean change**

To size a superiority trial whose primary endpoint is something like mean change from baseline in systolic blood pressure, two numbers must come from the user: the expected effect size and the expected standard deviation. The clinical-trial-protocol skill in the anthropics/life-sciences repository classes that endpoint as continuous and has Claude place those numbers in the command below, which writes its results to `waypoints/02_sample_size_calculation.json`. The script invoked is `scripts/sample_size_calculator.py`, run with `--type continuous`.

```bash
python scripts/sample_size_calculator.py \
  --type continuous \
  --effect-size [user provided value] \
  --std-dev [user provided value] \
  --alpha [user provided or 0.05] \
  --power [user provided or 0.80] \
  --dropout [user provided or 0.15] \
  --design superiority \
  --output waypoints/02_sample_size_calculation.json
```